**`DISABLE_GROWTHBOOK`**

`DISABLE_GROWTHBOOK` is the older name of the Claude Code environment variable `CLAUDE_CODE_DISABLE_FEATURE_FLAGS`, which turns off feature-flag fetching and thereby makes Remote Control and other dependent features unavailable. The older name still works. It is also the only name that Claude Code v2.1.124 through v2.1.318 read, because the newer name requires v2.1.319 or later.

```bash
export DISABLE_GROWTHBOOK="1"
claude
```